**Where `ca_cert_pem` and `discovery_base` appear**

The fields `ca_cert_pem` and `discovery_base` do not sit at the top level of the example federation issuer, the record of an external OIDC identity provider, returned by the Claude API's `GET /v1/organizations/federation_issuers/{federation_issuer_id}`. They are grouped with a `type` of `"discovery"` inside the object named `jwks`:

```json
"jwks": {
  "type": "discovery",
  "ca_cert_pem": "ca_cert_pem",
  "discovery_base": "discovery_base"
}
```